Between two hearings, a litigator has a short gap and wonders whether setting up another legal plugin is too big a job to start now.

For the legal-builder-hub plugin in Anthropic's anthropics/claude-for-legal repository, the setup is deliberately brief. Its cold-start interview, the onboarding conversation run with `/legal-builder-hub:cold-start-interview`, states: "Unlike the other cold-starts, this one is short. Five questions, a recommendation, done."

The interview's stated purpose is narrow. It calls the plugin "the app store" and describes itself as the onboarding recommendation engine, which asks what the user does, recommends a starter pack of community legal skills, and installs the ones the user picks. The litigator can expect to answer five questions about her work, receive a recommendation, and choose what she wants from it.